**SOSL syntax**

SOSL is the search language that Salesforce's `GET /search` endpoint accepts in its `q` parameter. The API reference in the Salesforce plugin of Anthropic's claude-tag-plugins repository gives its form as:

```
FIND {term} [IN searchGroup] [RETURNING objSpec[, ...]] [WITH ...] [LIMIT n]
```

Only `FIND {term}` is unbracketed; the other clauses are optional. The `searchGroup` is one of `ALL FIELDS`, `NAME FIELDS`, `EMAIL FIELDS`, `PHONE FIELDS` or `SIDEBAR FIELDS`. An `objSpec` names an object and lists fields in parentheses, with its own filter, ordering and limit:

```
Account(Id, Name WHERE Industry='Tech' ORDER BY Name LIMIT 10)
```